Declaring a larger context window on an `inferenceModels` entry in Claude Desktop on third-party (3P), through `behavesAs` or through `supports1m` and `prefer1m`, changes the window that sessions work with, not what the model accepts. If the model accepts less than was declared, requests past its real limit fail at the provider. When sessions reach the model through a gateway, the session then compacts the conversation only if the gateway forwards the provider's too-long error unchanged.